Two goals pull against each other in a shipping-logistics copilot. It has functions for carriers, customs forms, pallet counts and dock schedules, and the developer wants Claude to see only what a conversation needs while still getting cache hits on every turn.

The tool search tool on the Claude API is built for loading tools on demand without breaking the prompt cache. The setup has three parts:

1. Keep a small set of always-loaded tools, with `cache_control: {"type": "ephemeral"}` on the last tool in `tools` so the tool-definitions prefix is cached.
2. Mark the rest with `defer_loading`, which keeps them out of the system-prompt prefix.
3. Let Claude discover deferred tools through tool search as the conversation calls for them.

Discovered tools arrive as `tool_reference` blocks in the conversation history. Because the prefix is untouched, the same cache hit carries across every turn.